Workspaces and Developer API keys on one side, groups on the other, and members on both: that is how the manageable objects divide between a Claude Console organization and a Claude Enterprise organization. A program written for the Console side works with members, workspaces and keys, while one written for the Enterprise side works with members and groups. Both programs use the Admin API, and the Enterprise work goes by the name User management.